An agriculture app processes drone photos of a field, and the job reports one line per plot. While Claude was busy composing a reply, three lines piled up: north done, south done, whole job finished. Should the app send three separate updates?

With async tools on the Claude API (for custom tools, on models that support them), each `user` message holds a single result per call. Outputs that arrive after the call's first answer are late outputs, and several of them are combined into one `tool_result` block. Text pieces are separated by a line break, and the block takes the `status` of the newest output, here `completed`.

```json
{
  "type": "tool_result",
  "tool_use_id": "toolu_01",
  "content": "North plot done.\nSouth plot done.\nJob 12 finished.",
  "status": "completed"
}
```

One join isn't allowed: a late output can't be attached to the call's first running result, the one with `"status": "running"` that made the call async.